Every night a cron job written by a backend developer wipes old transcripts and uploads from the volume where her team's Claude Code sessions run. She would like to retire the script.

In a Claude Code self-hosted environment (public beta on Team and Enterprise plans), the runner that executes cloud sessions can do this cleanup itself. It creates per-session directories under `<base-dir>/_sessions/` and leaves them by default. Starting it with this flag makes it delete each session's directories as that session ends:

```
--remove-session-state
```

The deletion is best-effort. If the runner is killed before its cleanup runs, the directories stay, so she may still find leftovers after a hard stop. The flag also leaves some things alone regardless: the canonical clone of each repository remains, as do files that a session wrote elsewhere on the host, such as in the temporary directory.